# How to Set the Model When Creating a Managed Agent

When you create an agent in Claude Managed Agents (beta) with `client.beta.agents.create`, the `model` parameter takes a string or a config object. The snippets show Python values for that parameter.

**1. Start with a string if standard speed suits you.** A bare model name runs at `standard` speed.

```python
model = "claude-opus-5-6"
```

**2. Switch to an object for more control.** Alongside `id`, the object accepts `speed`, `effort` and `inference_geo`.

**3. Set effort.** The levels are `low`, `medium`, `high`, `xhigh` and `max`. Write the level as a plain string or wrap it in an object with a `type` key.

```python
model = {"id": "claude-opus-5-6", "effort": "high"}
model = {"id": "claude-opus-5-6", "effort": {"type": "high"}}
```

**4. Pin the geography.** `inference_geo` fixes which geography serves the agent's model requests, and its values are `"us"` and `"global"`. The setting is also applied in a per-session `model` override, which replaces the agent's model for one session.

```python
model = {"id": "claude-opus-5-6", "inference_geo": "us"}
```

**5. Request fast mode only where it is offered.**

```python
model = {"id": "claude-opus-5-5", "speed": "fast"}
```

Within Managed Agents, Claude Opus 5.5 supports `speed: "fast"` on the Claude API and on Claude Models on Google Cloud (Anthropic managed). Claude Opus 5 supports it on the Claude API alone. Claude Opus 4.7 and Claude Opus 4.8 no longer have fast mode, and asking for it on either one returns an error. The support list for Opus 5.5 and Opus 5 describes Managed Agents and should not be assumed for Messages API requests.